**Graceful Error Handling pattern**

Graceful Error Handling is a pattern in the plugin-dev plugin's command-development reference (`plugin-features-reference.md`, anthropics/claude-plugins-official) for handling errors with helpful messages. The example Claude Code plugin command runs a script from the plugin directory, `${CLAUDE_PLUGIN_ROOT}`, on the file argument `$1`, and gives separate instructions for success and for failure.

```markdown
---
description: Process file with error handling
argument-hint: [file-path]
---

Try processing: !`node ${CLAUDE_PLUGIN_ROOT}/scripts/process.js $1 2>&1 || echo "ERROR: $?"`

If processing succeeded:
- Report results
- Suggest next steps

If processing failed:
- Explain likely causes
- Provide troubleshooting steps
- Suggest alternative approaches
```